**Q: My `read_resource` function in a Python MCP client complains that `AnyUrl` isn't defined. Where does that come from, and am I missing anything else?**

`AnyUrl` comes from `pydantic`. To read resources, which are the data a Model Context Protocol (MCP) server exposes under a URI, add these two imports to your Python MCP client:

```python
import json
from pydantic import AnyUrl
```

`AnyUrl` ensures proper type handling for the URI parameter, so you wrap the URI string in it when you make the request:

```python
result = await self.session().read_resource(AnyUrl(uri))
```

The `json` module handles parsing of JSON responses. You use it as `json.loads(resource.text)` when a text resource has the MIME type `application/json`.